Calendar reminders at a genealogy-research service were set from the Claude API's model schedule. The service, however, calls the deprecated Claude Opus 4.5 (`claude-opus-4-5@20251101`) through Claude Models on Google Cloud (Google managed), and a developer asks whether those reminders are right.

They may not be. Google sets the lifecycle dates for the models that this offering serves, and those dates can differ from the Claude API schedule. The date that matters for this service is the current retirement date on Google Cloud's "Anthropic Claude models on Agent Platform" page, at https://docs.cloud.google.com/gemini-enterprise-agent-platform/models/partner-models/claude.

The developer should look up Claude Opus 4.5 there and reset the reminders to match. Anthropic's Model deprecations page is still useful for a different purpose: it explains what the terms Deprecated and Retired mean.